`disallowedTools` is an optional field of `AgentDefinition`, the subagent configuration type in the TypeScript Agent SDK. It holds an array of tool names to explicitly disallow for that agent. Besides individual names, it accepts patterns at the level of an MCP (Model Context Protocol) server. `mcp__server` and `mcp__server__*` each remove every tool from the named server, and `mcp__*` removes every MCP tool from any server.

```typescript
const agent: AgentDefinition = {
  description: "Use for local refactoring",
  prompt: "You refactor code.",
  disallowedTools: ["mcp__*"]
};
```